For a warehouse inventory Q&A tool on the Claude API, the stronger model tier missed the quality floor at low effort and then cleared it at medium. The developer wonders whether the next model down, given more effort, could do the job for less.

That question is answered by an overlap probe. In an eval-driven walk over model tiers and effort levels, the passing cell becomes the incumbent with cost c*. After a fail-then-pass on tier k, any cell of tier k-1 projected to cost less than c* may still be run. The comparison pits the smaller model working hard against the smarter model barely trying.

To apply it, project the cost of each candidate cell on the lower tier and run only those under c*. This overlap is the single place where the walk branches.